**A 200x200 icon has 40,000 pixels, yet Claude counts it as 64 tokens. Where does 64 come from?**

Claude's vision feature reads an image in patches, not individual pixels. Each patch is a block of 28×28 pixels and is called a visual token. Divide the width by 28, divide the height by 28, round each result up, and multiply: `⌈width / 28⌉ × ⌈height / 28⌉`. For your icon, 200 / 28 rounds up to 8, and 8 × 8 is 64. In Python:

```python
import math

def visual_tokens(width, height):
    return math.ceil(width / 28) * math.ceil(height / 28)

visual_tokens(200, 200)    # 64
visual_tokens(1000, 1000)  # 1296
```

Images beyond the model's resolution limits are normally downscaled before processing, so their count follows the reduced size.